**Finding the switch**

Olu owns the Claude organization at a construction firm that uses Bedrock. He manages Claude Desktop from the Enterprise Admin Console and assumes estimators can log in to the same organization from Excel without further work.

Sign-in from the Claude for Microsoft 365 add-in is off by default, so an Owner or Primary Owner has to enable it:

1. On claude.ai, switch to the organization and open Organization settings, Products, Office Agents.
2. Turn on "Allow sign-in from the Claude add-in".
3. If the provider is Bedrock, also enter "IAM role for the Microsoft 365 add-in".
4. Select "Save changes".

Step 3 applies to Olu because his provider is Bedrock. Custom Bedrock base URLs and Bedrock Mantle aren't supported. After saving, he deploys the add-in, and Bedrock members need no credential from him.